Teams that need their own code, rather than Anthropic's `axt-verify`, to check the beta Access Transparency transparency log have two things to get right. The logic should follow Anthropic's verification checklist, covering steps such as the origin line, the checkpoint signatures, the append-only proof and each event's inclusion proof. The dependency should be able to handle ECDSA note keys, so choose a tlog-tiles library that supports them.